Per-user Zoom tokens belong in a persistent database such as MySQL, while one token shared across a whole account suits an ephemeral store like Redis. The first situation is User OAuth and the second is Server-to-Server (S2S) OAuth. This split is the advice of the zoom-oauth skill from the partner-built Zoom plugin for Claude in anthropics/knowledge-work-plugins, which illustrates it with `examples/user-oauth-mysql.md` and `examples/s2s-oauth-redis.md`.